Owen, an analyst, notices that a colleague asked Claude in Slack to explain a dip in sign-ups. Owen knows that the tracking script was broken that week, but he hesitates because he didn't start the conversation. He considers building his own finished version privately and sharing it later.

With Claude Tag, where people tag Claude in from Slack and each task gets its own thread, Owen should simply reply. Replying in a thread that someone else started is how work moves: a teammate can redirect the approach, add what the requester didn't know, or pick up the result and run with it. Claude is most useful where the team can see, steer and build on the work. For that reason a first draft posted in the thread is more useful than a polished one in a DM.